Relevant implementation notes in a developer handoff are helped by naming the tech stack, such as React + Tailwind. Boundary conditions are easier to spec when the user raises edge cases, with a question like "What happens with 100 items?" Exact measurements, tokens and component info can be pulled once the Figma link is shared. These are the three user tips of the `design-handoff` skill, part of the design plugin in Anthropic's anthropics/knowledge-work-plugins repository on GitHub.